**Q: My side project lives on my hosting provider's shared domain. Can I use that address as the homepage when I publish my Sign in with Claude app?**

No. A shared domain belonging to a hosting service doesn't qualify, so the homepage needs a domain of your own before you publish an OAuth app for Sign in with Claude, which is in beta.

You also need the ability to edit that domain's DNS records. The exception is a domain that your organization has already proven, meaning it has already shown control of the domain.

The homepage must be filled in ahead of publishing. The Claude Console offers two places to set it: the app's **Appearance** tab, or the **Prove your domain** step in the checklist on the app's page.